The ip-legal `clearance` skill, a first-pass trademark triage in Anthropic's claude-for-legal repository, sets its tone as "Crisp, concrete, honest about scope." A lawyer reading the output should know in ten seconds what the triage found, what it didn't, and what has to happen before anyone adopts the mark. Claude is told to use no hedging prose. The scope work is done by two fixed elements: the guardrail at the top saying the output is a first pass and not a clearance opinion, and the "this skill does not conclude" line on likelihood of confusion.